**Q: Read 20 outputs my grader failed in a Claude API summarization eval. Four were actually fine. Run the full pass anyway?**

Hold off. Four out of 20 is one in five, and the threshold is roughly one in ten: when more than that share of the marked-wrong outputs look like grader errors, fix the grader before any full pass.

With a grader that misfires this often, the comparison between prompts or models partly measures which variant happens to match the grader's blind spots, so the winner may only be the one whose style the grader accepts. Reading a handful of failures, as you did, is the right spot-check. Correct the grader using those four cases first.